**How to draft a firm payment reminder for a repeat late payer**

These steps follow the reasoning in firm-reminder.md, a reference example for the invoice-chase skill in Anthropic's Small Business plugin. The example addresses a fictional customer with a record of paying late, and each step reflects a point it gives for why its email works.

1. **Put the facts in plain view.** Name the invoice number, the amount, how many days the payment is overdue and the date it was originally due. The sample email does this in its first two sentences, for Invoice #1038, USD 450, 47 days past due, originally due March 11.

2. **Give one deadline.** The body should hold a single clear date for payment. The sample says, "Please remit payment by May 2."

3. **Make a single call to action.** A call to action is the thing the reader is asked to do, and here it takes the form of one payment link.

4. **Leave a professional out.** Invite the customer to reply if something about the invoice is in question, and do so without being apologetic. The sample's wording is: "If there's a question about this invoice, reply to this email and I'll sort it out quickly."

5. **Check the tone.** The example describes its target as "Firm but professional — no threats, no caps."

According to the plugin's README, every skill pauses before taking action, so nothing sends without the owner's say-so. The README also warns that the plugin does not provide financial, tax, legal, or HR advice, and that the owner should review all outputs before use.